Ken, a support desk lead at a retailer, is drafting instructions for what staff should do when the inference provider rejects their token mid-conversation. He planned to tell them to start a new session.

With a credential helper configured, Claude Desktop on 3P handles this case by default. The helper is the executable set in `inferenceCredentialHelper` that prints an inference token. When a running session's credential is rejected, the app runs it again with the environment variable `CLAUDE_HELPER_CONTEXT=mid-session-refresh`, aiming to recover without interrupting the user. For this value the helper should use a silent refresh, since the run is capped at 20 seconds. If the helper exits non-zero, Claude Desktop treats it as a refresh failure and shows it to the user.

Ken should confirm that `inferenceCredentialHelperSilentRefreshEnabled` isn't set to `false`, which turns this recovery off.